**How to take inventory of Claude Tag Bundles through the API**

An inventory built with the Claude Tag API (beta, Claude Enterprise organizations only) is read-only work, but it has gaps that the report should state.

1. **List the Bundles.** The on-call Bundle, which claude.ai attaches as part of an on-call setup, can be listed and read. Mark it as not editable, because changing its contents returns `400` with `bundle_on_call`.
2. **Note what the list omits.** Bundles that Claude Tag manages for itself never appear, and asking for one returns `404`. A channel's own Bundle is an example, and it's changed in claude.ai.
3. **Read the targets.** A Bundle target records one Bundle attached to one Slack channel or workspace. This Python request needs both the target ID and the Bundle ID:

```python
client = anthropic.Anthropic()

target = client.beta.organization.claude_tag.bundles.targets.retrieve(
    "btgt_011CZkZpBv9yQd6wKhAr8MnU1CZkZwPd5fSj8tMxUr3ZcH",
    bundle_id="capp_011CZkZjLP1cWxj5EtMmdgbq",
)

print(target.type)
```

4. **Treat targets as incomplete.** The API can change Bundles attached to channels, group direct messages, workspaces, or Slack defaults (Claude Tag's **Slack** page in claude.ai), and a channel rule that applies a Bundle by channel name doesn't block changes. Most other attachments are unsupported, such as one to a project or to a whole Enterprise Grid. Most of those have no Bundle target, so a target list might not reveal them.
5. **Handle a bare `403`.** The checks on organizations with restricted changes don't apply to reads. An organization that uses a customer-managed encryption key (CMEK) is the exception to plan for, since it can get a `403` with no `error_code` on any request.